Under zero data retention (ZDR), some Claude models fall into a group called Covered Models, to which restrictions apply. That condition matters when checking whether Claude can return exact supporting passages from documents under ZDR. The feature that returns those passages on `/v1/messages`, named citations, is ZDR eligible, subject to the Covered Models restrictions.